Amara freelances and is signed in to Claude Code with her own claude.ai account. For one client she has a separate saved credential, and she has been logging out of claude.ai each time to make sure the client's one gets used.

She can name the credential instead. An Anthropic profile is a named credential configuration file, and putting its name in the `ANTHROPIC_PROFILE` environment variable ranks it above a claude.ai login in Claude Code. That is true for both auth modes: `oidc_federation` (set up for Workload Identity Federation) and `user_oauth` (from `ant auth login` or a Console sign-in without an API key).

```bash
export ANTHROPIC_PROFILE=client-work
claude
```

A Claude Console API key saved by `/login` still outranks the named profile until `/logout` removes it. The variable isn't read in bare mode, Claude Desktop or cloud sessions.